`compose.config.yaml` should remain the home of any setting that belongs in the settings file of a self-hosted Claude Managed Agents Compose stack. Most settings also have an environment variable, yet setting one for such a setting is unsafe in this stack. If the file depends on that setting, `docker compose up` can fail, and the server can be left down. The exception is a case where Anthropic's instructions for the self-hosted product tell you to set the variable.